**`active`: the status to wait for on EFS buckets and keys**

`active` is the status that every bucket and key must reach after a platform saves data controls for Enterprise Frontier Safeguards (EFS, beta) on Google Cloud. Anthropic checks each one, usually in about half an hour. Keep retrieving the settings until all of them show it. When a check fails, correct whatever the response names, then save the settings once more. In the Python SDK:

```python
client = anthropic.Anthropic()

controls = client.beta.organization.providers.google.projects.data_controls.retrieve(
    "123456789012"
)

print(controls)
```